A nonprofit's board secretary wants reminder emails that show each meeting's title, time and link. The volunteer writing the script has stored only the meeting numbers and needs to look up the rest.

According to the rest-api skill of the Zoom plugin, a partner-built Claude plugin in anthropics/knowledge-work-plugins, a meeting's details are retrieved with `GET https://api.zoom.us/v2/meetings/{meetingId}`. The request carries the bearer token and no body:

```bash
curl "https://api.zoom.us/v2/meetings/93123456789" \
  -H "Authorization: Bearer ACCESS_TOKEN"
```

The response is JSON whose fields include `topic`, `start_time` and `join_url`, the three values the reminders need. In Node.js, the skill's `getMeeting` helper makes this request and returns the parsed object:

```javascript
const meeting = await getMeeting(accessToken, 93123456789);
console.log('Meeting:', meeting.topic);
console.log('Start time:', meeting.start_time);
console.log('Join URL:', meeting.join_url);
```